Half a million output tokens come to $40 USD at a rate of $80 USD per million, which Claude Fable 5.2 and Claude Mythos 5.2 both charge on the Claude API in one particular mode, alongside $16 USD per million input tokens. In that mode, Claude Opus 5.5 bills $40 USD per million output tokens and $8 USD per million input tokens. The mode is fast mode, requested in the Messages API with `speed: "fast"`.